**Glossary for a CMEK setup meeting (Claude Platform on AWS)**

**CMEK.** Customer-managed encryption keys. On Claude Platform on AWS, the work has an AWS half and a Claude half. Someone creates the key in AWS, using the KMS console or the AWS CLI. Someone then signs in to the Claude Console through AWS, adds the key and attaches it to a workspace.

**KMS key.** The AWS KMS key itself. It must be symmetric, with encrypt and decrypt usage and KMS as the key material origin. It is created in the AWS account that hosts the organization, in the region where the workspace is.

**Single-Region key.** The regionality to choose. Anthropic rejects a multi-Region key when it is added.

**Alias.** A name for the key, such as `anthropic-cmek`, entered in the KMS console's wizard. An alias ARN is rejected when the key is added in Claude.

**Key ARN.** The ARN of the key itself, and the item that passes from the person working in AWS to the person working in Claude. Giving the key an alias doesn't change which ARN to supply.

**Add.** To enter the key in the Claude Console under **Encryption keys**.

**Attach.** To assign an added key to a workspace. This action can't be undone.

**Access Transparency.** A setting that attaching a key turns on for the workspace, unless it is on already. It can't be turned off. Anthropic can refuse the attachment if the Compliance API isn't on or the organization isn't approved for Access Transparency.